**Is there a way to see what a Zoom Team Chat bot card will look like while I'm designing it, or do I have to write all the JSON by hand and guess?**

There is a tool for this. The Zoom plugin's message card reference, part of the team-chat skill in the anthropics/knowledge-work-plugins repository, points to the Team Chat App Card Builder at https://appssdk.zoom.us/cardbuilder/ for testing cards. It lists three uses: previewing card designs, testing layouts and generating JSON. The preview and layout testing answer your first concern, because you can look at the design there. JSON generation answers the second, because the builder can produce the JSON for you.